The earnings-analysis skill, part of the earnings-reviewer agent plugin in Anthropic's financial-services GitHub repository, writes equity research updates on quarterly results for companies already under coverage. Its Phase 2, Analysis, is budgeted at 2-3 hours. During that phase the skill runs a beat/miss analysis (whether results exceeded or fell short of estimates) for each key metric, breaks results down by segment, geography and product, analyzes margins and guidance, and updates the financial model and estimates.